# Three Deadline Fields Compared in renewal-tracker

Each entry in the YAML register kept by the renewal-tracker skill (commercial-legal plugin, Anthropic's claude-for-legal repository) describes one agreement. Beside fields such as `counterparty`, `agreement`, `annual_value`, `business_owner` and `status` (active, cancelled, renewed or lapsed), it holds three dates that look alike and answer different questions.

| Field | What it is | How it is derived |
|---|---|---|
| `cancel_by_calendar` | The raw arithmetic | Term end minus `notice_period_days`, or whatever the clause specifies |
| `cancel_by_effective` | The last business day on which notice is effective | The calendar date, rolled back where needed |
| `send_by_effective` | The day the notice must be sent | `cancel_by_effective` minus `transit_buffer_days` |

The gap between the first two dates is explained in `cancel_by_roll_note`. Both dates are always recorded, and every computed `cancel_by_effective` carries this `cancel_by_provenance` tag, so that the warning travels with the date and does not depend on nearby prose:

```yaml
  cancel_by_provenance: "[model calculation — verify against the notice clause]"
```

The gap between the second and third dates depends on how notice is delivered. Electronic notice has a buffer of 0 days, domestic certified mail has 5 and international registered post has 10, or the contract's own figure applies if it gives one. A detail column in the upcoming-renewals report displays `cancel_by_effective`, `notice_method` and `transit_buffer_days`, which lets a reader see the difference and dispute the buffer.

Defaults give way to contract language. The skill tells Claude to search for wording such as "business day," "received by" and "deemed received," for a 5:00 p.m. local-time cutoff, and for a notice-method clause. A contractual definition of business day or of receipt mechanics controls, and Claude is to flag any conflict with the default roll-back.